**Design note: what SEP-2133 fixes and what it leaves open**

SEP-2133, created 2025-01-21 and now Final, set up a framework for extensions to the Model Context Protocol (MCP), which are optional additions beyond the core protocol. This note sorts its decisions for anyone planning an extension. The proposal is a historical record, and later protocol changes appear in the current specification.

**Fixed: release independence.** An extension's evolution is separate from that of the core protocol. A new version MAY be published with no review by the core maintainers. Bug fixes, minor updates and non-breaking enhancements go through the maintainers of the extension repository and need no new SEP.

**Fixed: where support is declared.** Clients use `ClientCapabilities` and servers use `ServerCapabilities`. A further location, the Server Card, was named as well, but it was in progress at the time of writing.

**Half fixed: versions.** Extensions SHOULD carry versions. The proposal prescribes no exact scheme for them.

**Open: several larger topics.** The proposal gives a list, which it calls incomplete, of what it does not address:

- *Schema*: there is no mechanism for an extension to advertise how it modifies the schema.
- *Dependencies*: it is unspecified whether or how an extension may depend on particular core protocol versions, on other extensions, or on versions of them.
- *Profiles*: no way of grouping extensions is defined.

These omissions were deliberate and do not signal that the topics are unimportant. The aim was to get an initial extension structure started and to postpone the more complex and debatable technical questions, which may be added later.